**We restricted an environment to its own list of hosts and changed what one role is allowed to do. Will self-hosted Claude Managed Agents 0.18.0 still honor that after a rollback?**

It won't. Releases 0.18.0 and earlier ignore an environment's own list of hosts, and they also ignore any changes to what a role may do. This is one of the changes that a rollback can require outside the old release's configuration files. When you return to 0.18.0 or an earlier release, enforce those limits in your firewall or your identity provider, since the release itself doesn't apply them.